**`client.with_options(...).messages.create(...)` for a conversation-tagged request**

`client.with_options()` in the Anthropic Python SDK returns a client copy, and chaining `.messages.create()` onto it sends a request with that copy's OpenTelemetry settings. This is the way to attach a `conversation_id`, which links calls into one conversation in traces:

```python
message = client.with_options(
    open_telemetry={**client.open_telemetry, "conversation_id": "conv_42"}
).messages.create(
    model="claude-opus-5-6",
    max_tokens=1024,
    messages=[{"role": "user", "content": "Hello, Claude"}],
)
```

The method swaps the entire `open_telemetry` value instead of adding a key, so the dict begins with `**client.open_telemetry`. Both content modes export the ID, so it should hold no personal data or secrets.